The Zoom plugin's REST API runbook, in Anthropic's knowledge-work-plugins repository, devotes its second step to scope and account context. It advises three things. First, verify that the OAuth access token contains the scopes the operation requires. Second, when the operation is an admin or account-level one, verify the permissions of the app and the account. Third, re-authorize after any change to scopes.